**Q: `"type": "ephemeral"` sounds fixed and short-lived. Do I swap in another type to keep a Claude cache entry around longer?**

Keep the type and add a field. In Claude API prompt caching, the entry's lifetime (its TTL, or time to live) is set with `ttl` inside the same `cache_control` object:

```json
"cache_control": {"type": "ephemeral", "ttl": "1h"}
```

That marker gives the entry a one-hour lifetime. Without `ttl`, the default of 5 minutes applies:

```json
"cache_control": {"type": "ephemeral"}
```

Both forms use `"type": "ephemeral"`. The longer lifetime has a price at write time: a 1-hour write costs 2× the base input price, compared with 1.25× for a 5-minute write.